Late on a Friday, Kwame from a facilities team asks Claude in Claude Code to roll out a software version to the door tablets. No confirmation comes back. Claude passes along this error:

```plaintext
MCP server "rooms" tool "install_on_tablets" sent no response or progress for 300s; aborting.
```

Claude gets a message like this when an MCP tool reaches Claude Code's idle timeout, the limit on how long a tool may go without sending a result or a progress update. The text names the server (`rooms`) and the tool (`install_on_tablets`). `300s` stands for 300 seconds, which is five minutes, the default for a server that Claude Code reaches at a URL over HTTP.

Kwame can forward the error to the server's developers. Their fix is to make the tool send a progress update, a short message on how far along it is, after each tablet.